**My router picks a different Claude model per request. Must I check each one for tracing compatibility?**

*I've started a spreadsheet of model IDs, such as `claude-sonnet-5-6` and `claude-haiku-5-5`, with a "traceable?" column.*

You can drop that column. OpenTelemetry tracing in the Anthropic SDK, which emits a span for each request the SDK sends, is available on every model, so `claude-sonnet-5-6` and `claude-haiku-5-5` both qualify.

The useful columns are platform and API. Every supported platform lists the Messages API. Managed Agents appears on only three: the Claude API, Claude Platform on AWS, and Claude Models on Google Cloud (Anthropic managed). Microsoft Foundry, both Amazon Bedrock variants, and Claude Models on Google Cloud (Google managed) list the Messages API alone.